A finance operations lead turned off **Respond in all channels** so that Claude would answer only in her pilot channel, yet it still replies in a sales channel that someone set up months ago.

That channel probably has its own Claude Tag setting, and a channel's own setting wins over an off setting above it. Pages with an override are easy to recognize: under the switch they show **Set for this workspace** or **Set for this channel**. She opens each such page under **Claude's access > Channels** and clicks the **Use inherited setting** link beside that line. The workspace or channel then follows the off state on the **Slack** page.

Workspace pages need checking as well as channel pages. Once the overrides are reset, she turns on **Enable Claude Tag in this channel** for the pilot channel only.